**Q: An MCP server makes a request in a Bedrock Managed Agents session. Possible replies?**

Three: accept, decline or cancel. In the beta Managed Agents API on Amazon Bedrock, an answer to an MCP server's request is an MCP elicitation response, and its type is `BetaManagedAgentsBedrockMCPElicitationResponse`.

```
BetaManagedAgentsBedrockMCPElicitationResponse =
  BetaManagedAgentsBedrockMCPElicitationAccept
  or BetaManagedAgentsBedrockMCPElicitationDecline
  or BetaManagedAgentsBedrockMCPElicitationCancel
```

Decline and cancel are separate variants with their own types, so the answer is not a simple yes-or-no value. The request itself, `BetaManagedAgentsBedrockMCPElicitationRequest`, goes from the MCP server to the person who created the session.